A newly hired business development rep has her first call with a large manufacturer in two days. She knows almost nothing about the company, and her manager expects the background written up in the team's usual layout.

Anthropic lists account briefs and plans among the work that sales teams hand off to Claude. The rep asks Claude to research the account, and Claude looks across four kinds of material: the web, filings, news, and the team's CRM. She can get either a one-page brief or a full account plan, produced in her team's format.

Every fact in the result is linked to its source, so she can open the filing or article behind a statement before repeating it to the customer. Anthropic says the document is ready before the first call.